The clinical-trial-protocol skill, part of Anthropic's anthropics/life-sciences repository, lists the assumption checks for a protocol's statistical plan. Normality is checked with the Shapiro-Wilk test and Q-Q plots, homogeneity of variance with Levene's test, and proportional hazards with Schoenfeld residuals. If an assumption is violated, the plan turns to transformations or nonparametric tests. These checks are written into subsection 9.4.1 (General Approach) of the generated protocol.